How does a worker authenticate inside a single-session container on a self-hosted Claude Managed Agents environment? Not with `ANTHROPIC_ENVIRONMENT_KEY`, which would hand it access to all sessions there. From Python SDK 1.5.0, TypeScript SDK 0.125.0, Go SDK 1.72.0 or `ant` CLI 1.32.0 onward, the secret on the polled work item is enough, and it covers memory stores as well. That value, `work.secret`, must stay out of logs and out of any other session's sandbox. The orchestrator injects it as `ANTHROPIC_WORK_SECRET`.